# Decision guide: which role to request in a Claude API organization invite

The `role` that `POST /v1/organizations/invites` accepts depends on the type of organization that sends the invite, so the organization type is the first thing to settle.

| Organization type | Accepted `role` values | Condition |
|---|---|---|
| Console and API | `user`, `developer`, `billing`, `claude_code_user` | `admin` cannot be assigned through the API |
| Claude Enterprise | `user`, `managed` | `managed` needs `write:rbac_groups` in addition to `write:members` |

**If the organization is a Console or API organization,** pick one of its four roles. An onboarding script cannot make the new person an `admin` through this endpoint.

**If the organization is on Claude Enterprise,** the choice is between `user` and `managed`. Before choosing `managed`, confirm that both scopes are present, because `write:members` alone is not enough.

**If the person should land in RBAC (role-based access control) groups,** add `rbac_group_ids`, an array of at most 100 group IDs. The groups are assigned when the invite is accepted. A non-empty array works only for a Claude Enterprise organization with RBAC groups, and only with a key that carries `write:rbac_groups`.

**If the plan is to copy a role from an invite object into a new request,** check the value first. The `role` on a returned `OrganizationInvite` is an `OrganizationRole`, which has nine values: `admin`, `billing`, `claude_code_user`, `developer`, `managed`, `membership_admin`, `owner`, `primary_owner` and `user`. Four of them (`admin`, `membership_admin`, `owner` and `primary_owner`) are not among the values that a create request can name.